**Worked Example: Scopes for a Scheduling App That Also Handles Clips**

Suppose a developer is building an app on Zoom Calendar and Zoom Clips and looks up each API call in the granular scopes reference of the Zoom plugin, part of Anthropic's knowledge-work-plugins repository. That reference lists the OAuth scopes, or permission strings, for each Zoom endpoint.

The app first checks availability by querying freebusy information for a set of calendars. The reference assigns that query `calendar:read:list_events` or `calendar:read:list_events:admin`, so the scope that lists events covers both calls. To draw its calendar view, the app gets the color definitions for calendars and events with `calendar:read:color`, whose admin form is `calendar:read:color:admin`.

Booking involves four more scopes. The app inserts a new event with `calendar:write:event`, fetches it with `calendar:read:event`, changes it with `calendar:update:event` and removes it with `calendar:delete:event`. Like the list scope, each has an `:admin` variant.

A preferences screen works with the authenticated user's calendar settings. It lists them all with `calendar:read:list_settings` and gets one with `calendar:read:setting`, neither of which is listed with an `:admin` variant. Patching uses `calendar:update:setting` or `calendar:update:setting:admin`.

Finally, the app gets a clip with `clips:read:clip`, downloads it with `clips:read:download_clip` and deletes it with `clips:delete:clip`, which is a soft delete. These three have `:admin` variants too.

The unsuffixed list comes to twelve scopes:

```
calendar:read:list_events
calendar:read:color
calendar:write:event
calendar:read:event
calendar:update:event
calendar:delete:event
calendar:read:list_settings
calendar:read:setting
calendar:update:setting
clips:read:clip
clips:read:download_clip
clips:delete:clip
```